Claude Desktop reads neither the shell's environment nor a `.env` file, so an MCP server it launches for Claude Managed Agents gets `ANTHROPIC_API_KEY` and `CLAUDE_ENVIRONMENT_ID` from the `env` block of its config entry:

```json
"env": {
  "ANTHROPIC_API_KEY": "<your key>",
  "CLAUDE_ENVIRONMENT_ID": "<from step 1>"
}
```

Here the second placeholder is the previously created environment's ID. On macOS the block belongs to a `managed-agents` entry under `mcpServers` in `~/Library/Application Support/Claude/claude_desktop_config.json`, alongside absolute paths to `bun` and `src/server.ts`, and Desktop must be restarted afterward. That is how Anthropic's `mcp-server-typescript` quickstart is set up for Desktop.